**Using your identity provider's tokens for a tunnel**

To have a tunnel stack present tokens from a Kubernetes cluster, AWS IAM, Google Cloud or GitHub Actions, first register that provider as an OIDC issuer in the Claude Console, under **Workload identity** on the **Issuers** tab, if your organization has none yet. Programmatic access for MCP tunnels (research preview on Claude Platform) also calls for a federation rule, chosen or created inline in the **Federation rule** picker as you create the tunnel. The scope that rule needs is `workspace:manage_tunnels`.